**Q: If I give alts-brief a cutoff date, everything from the portfolio platform gets cut to that window, right?**

Only one part does. In the alts-brief skill of Anthropic's Claude for Financial Advisors plugin, the portfolio-platform read is time-bounded in parts. Balances, the investment policy statement (IPS) target and household assets under management (AUM) are the latest the platform reports. Private-fund cash movements cover the lookback window, which by default runs since the last brief, or trailing 12 months for a first brief, and ends at the advisor's cutoff date if one was given. Upcoming capital activity is every future-dated call the platform returns, and it is never cut to the lookback.